"It worked on turn 12, so why is turn 13 broken?" asks the developer of a board-game rules helper on Claude Mythos 5.1. On turn 12, his code had asked the Claude API to discard outdated reasoning after a tool description was reworded. Turn 13 went out with default settings and returned a 400 error.

Nothing was repaired on turn 12. A thinking block that fails the prefix check, the comparison of its preceding `system`, `tools`, and messages against what Claude originally saw, remains invalid on every later request that sends it while the change is in place. The value `"drop_block"` for `thinking.block_binding.prefix_mismatch_behavior` acts on one request and isn't remembered. With the setting unset, Claude Mythos 5.1 answers a failed check with a 400 error.

He should send `"drop_block"`, with the beta header `thinking-binding-controls-2026-08-01`, on that conversation's later requests too. Dropping blocks can cost more.